Tomás is writing an onboarding sheet for new hires at a game studio. Two senior engineers gave him different commands for the thorough cloud review they run before merging, and he doesn't know which one to write down.

Both engineers mean ultrareview, the research preview feature in Claude Code that sends a fleet of reviewer agents into a cloud sandbox to look for bugs. The command is this one:

```text
/code-review ultra
```

The shorter form that the second engineer uses is an alias:

```text
/ultrareview
```

That alias carries a condition: `/ultrareview` works as an alias when ultrareview is available to the account. Tomás therefore lists `/code-review ultra` as the command on his sheet, and notes underneath that `/ultrareview` does the same thing for people whose accounts have ultrareview available.